An office manager at a landscaping firm forwards the weekly numbers to two partners and wants each report laid out the same way, so they know where to look. The report-builder skill in Anthropic's small-business plugin gives Claude a fixed chat summary format:

```
## <Report name> — <period>

<One sentence: the single most important thing this report says.>

**<Metric 1>** — <value>, <delta versus comparison>
**<Metric 2>** — <value>, <delta versus comparison>
**<Metric 3>** — <value>, <delta versus comparison>

### What stands out

- <Finding, naming the specific record or group and the number>
- <Finding>
- <Finding>

### Worth a look

- <Anything that needs a decision, with the suggested next step>

<Workbook attached. Tabs: summary, one per metric group, raw data.>
```

The heading carries the report name and period, and one sentence states the main point. Each bolded metric has a value and a delta, meaning its change versus a comparison. Findings go under "What stands out," decisions and suggested next steps go under "Worth a look," and the last line lists the tabs of the attached workbook.